**If I click Rotate token on my MCP tunnel, the old token stops working right away, correct? What do I change on my side?**

Correct. Choosing **Rotate token** for an Anthropic MCP tunnel in the Claude Console invalidates the old token immediately. The token is the secret that authenticates the tunnel's outbound connection.

In the Docker Compose setup built by the mcp-tunnels plugin's `/create-docker-mcp-tunnel` command, cloudflared (the tunnel agent) gets the token from the `TUNNEL_TOKEN` variable in the `.env` file. Update `TUNNEL_TOKEN` there with the new value and then run:

```bash
docker compose up -d cloudflared
```